**Signs that an agent needs memory**

*I'm a product manager, not an engineer. The team proposes adding Claude's memory tool to our writing assistant. How do I tell whether it suits the product?*

Check your requirements against three needs. The memory tool, which lets Claude keep files that persist between conversations, is worth considering when an agent has to:

- maintain project context across multiple sessions, such as a manuscript edited over weeks;
- apply lessons from past interactions, decisions, and feedback to new tasks, such as an editor's earlier comments;
- build up a knowledge base over time.

If one of these describes the assistant, the proposal fits. Plan for engineering work too: the tool is client-side, so your team supplies the storage and the code that runs Claude's file requests. It works with all Claude 4 and later models.